**Which Claude models does Deepgram use, and for what?**

The answer differs for internal work and for the product. Inside Deepgram, Claude Opus handles heavy coding and reasoning, and Anthropic's case study describes it as better at tool use. Claude Haiku covers high-volume automation.

On the product side, Deepgram's Voice Agent API pairs the company's own Nova, Flux and Aura voice models with Claude as the reasoning step. The tier decides which model that is: Claude Sonnet on the Advanced tier and Claude Haiku on the Standard tier. End-to-end latency is under about 700ms.